**Decision guide: choosing a geometry path**

In the Claude for Manufacturing plugin, the customer-inquiry-intake skill has Claude record what geometry arrived for each line of a customer's request for quotation. Every file or statement from which the part's shape can be read goes into `geometry_inputs` with its name, type, revision and source. The line's `geometry_path` then depends on what the package holds.

- **Is there a drawing, plus a different prior part's model named as the starting point?** Set `B`. Downstream, that model is adapted and saved as new. Without the model, the line is `C2`.
- **Is there a drawing otherwise?** Set `C2`, the normal case.
- **Is there a STEP or 3D file but no drawing?** Set `C1`. The file is imported and read, nothing is generated, and STEP import is unverified.
- **Are there written specifications but no drawing?** Set `A`. The result is a ROM (rough order-of-magnitude figure) at most, never a firm quote.
- **Is there only a part number, for a repeat part?** Set `none`. The part is priced from its routing after Gate 3, or it becomes a question.

A new revision of a part the plant has already run can look like `B`, yet it is `C2`. Its drawing is the geometry. The earlier revision's routing and actuals are history for the quote-build skill, not a model to adapt, and Claude does not present the old routing as where pricing will start, because a routing for another revision is superseded.

Classification only reads the package and never builds anything, and no line is relabelled to a path it is not. That fits the skill's scope, which ends at its registers, questions and bid/no-bid recommendation and leaves machine hours, cycle times and costing to quote-build. If the customer never replies to those questions, the inquiry is surfaced as stale and is not cancelled, declined or closed.